**Q: Must I configure compression somewhere for OpenTelemetry exports from the Claude API? I want to know what encoding my receiver will see.**

Expect gzip. The Claude API compresses the requests that carry spans to your endpoint and labels them with `Content-Encoding: gzip`.

There's a fallback for receivers that reject this. When your endpoint answers a compressed request with `400`, `406`, `415` or `422`, the API resends those spans right away with no compression. After that, it usually keeps that destination's requests uncompressed for about a day. The fallback is temporary, so a receiver should be ready for either form. Check the `Content-Encoding` header on each request to decide whether to decompress the body.